**Q: Our token endpoint usually answers in six or seven seconds. Claude's limit is ten, so we're safe, aren't we?**

Not reliably. Claude does wait up to 10 seconds for a connector's OAuth discovery, registration, and token endpoints, and up to 30 seconds for refresh token requests, but you should aim well under those limits. A token endpoint that takes several seconds to respond produces intermittent connection failures for users, and yours is in that range.

Any request that runs past the window counts as a failed flow in Claude, even when your server finishes it afterward. If slow downstream calls are behind the delay, avoid buffering the response behind that work, and check whether a proxy, gateway, or WAF is holding it.